Which constant enables context editing in a Java call to the Claude API? The feature is in beta, and its header constant is named after context management instead: `AnthropicBeta.CONTEXT_MANAGEMENT_2025_06_27`. With the Anthropic Java SDK, it is handed to `.addBeta()`, and the result of the call is a `BetaMessage`.

```java
AnthropicClient client = AnthropicOkHttpClient.fromEnv();

MessageCreateParams params = MessageCreateParams.builder()
    .model(Model.CLAUDE_OPUS_5_6)
    .maxTokens(1024L)
    .addBeta(AnthropicBeta.CONTEXT_MANAGEMENT_2025_06_27)
    .addUserMessage("Hello, Claude")
    .build();

BetaMessage message = client.beta().messages().create(params);
```

The `MessageCreateParams` used here is the one in `com.anthropic.models.beta.messages`.